The source-management skill of Anthropic's Enterprise Search plugin handles "What's the status of..." questions as status queries. It places the task tracker, written with the placeholder ~~project tracker, at the top because it holds the authoritative status. Below it come chat for real-time discussion, cloud storage for status docs and reports, email for status update emails, and the wiki for project pages. The ranking sets weight and does not exclude any connected tool.